Trailing text and a trimmed tool list each break the reply to a mixed `tool_use` response, a Claude Messages API response with client tool calls and a server tool still waiting. For web search, text after the `tool_result` blocks produces ``was found without a corresponding `web_search_tool_result` block``; with programmatic tool calling the message includes `only tool_result blocks are allowed`. Dropping the waiting tool from `tools` produces ``but no `web_search` tool was provided``. Tool names vary for other server tools. All of these are a 400 `invalid_request_error`.